**How Cowork's built-in browser works**

Cowork's built-in browser is the browser that Anthropic added to Cowork in the Claude desktop app. It opens in the side panel when a task needs a website. Inside it, Claude navigates, reads, clicks and types. Anthropic's changelog gives two examples of this work: filling in a form and pulling numbers from a dashboard.